An online tutoring startup is writing the staffing plan for its Claude-based homework helper. The team is moving its workspace to Enterprise Frontier Safeguards (EFS), a Claude Platform feature in beta, and the draft says that people at Anthropic will keep looking at Safety Cases.

That line in the plan is wrong. Under EFS, Anthropic Human Review is always off, so the job of reviewing Safety Cases belongs to the startup's own team. The plan needs named reviewers inside the company.

With a customer-owned Google Cloud Storage bucket, those reviewers need to list and read files under `transcripts/`, `review-cases/`, `review-summaries/`, `review-notices/`, and `review-responses/` in the folder named after the Anthropic organization ID. Responding also takes create access under `review-responses/`. The setup file doesn't grant this, so the startup grants it in Google Cloud IAM.